When Claude requests a tool through the Claude API, the Python application receives the tool's name and input and must find the matching function to execute. A lookup by name solves this:

```python
tool_functions = {
    "get_team_members": get_team_members,
    "get_expenses": get_expenses,
    "get_custom_budget": get_custom_budget,
}

result = tool_functions[tool_name](**tool_input)
```

Here `tool_name` and `tool_input` come from the tool use block's `name` and `input`. The name-to-function dictionary is called `tool_functions` in the Claude Cookbook's Programmatic Tool Calling (PTC) tutorial from November 24, 2025.